`ip-renewal-watcher` is a scheduled agent that comes with IP Legal, a Claude marketplace plugin for intellectual property (IP) practice. On each run, the agent reads the IP portfolio register, computes what is due, and posts a ranked deadline report to a configured channel. Its default schedule is weekly.